The path /v1/organizations/claude_code/managed_settings/rbac_group_default has no ID segment, so reading or changing the role-based access control (RBAC) group default for Claude Code managed settings needs only a context and a params struct. A GET reads it, a POST changes it, and each response is a `*anthropic.BetaClaudeCodeRBACGroupDefaultManagedSettings`. The Anthropic Go SDK covers these with `Get` and `Update`, the sole methods of the beta service `client.Beta.Organization.ClaudeCode.ManagedSettings.RBACGroupDefault`.

```go
// query: anthropic.BetaOrganizationClaudeCodeManagedSettingRBACGroupDefaultGetParams
current, err := client.Beta.Organization.ClaudeCode.ManagedSettings.RBACGroupDefault.Get(ctx, query)

// params: anthropic.BetaOrganizationClaudeCodeManagedSettingRBACGroupDefaultUpdateParams
updated, err := client.Beta.Organization.ClaudeCode.ManagedSettings.RBACGroupDefault.Update(ctx, params)
```